A client without the UI extension should still get useful text back from a Model Context Protocol (MCP) server whose tools have UI enhancements. A client that lacks an authentication extension the server requires can be treated differently: the server is permitted (MAY) to turn the connection away. One case falls back and the other refuses. Both are the examples of graceful degradation given in SEP-2133, the extensions proposal from 2025-01-21, which is kept as a Final historical record.